Wanjiru maintains her company's Cowork setup and is reading through the enterprise-search plugin. She wants to know which part turns a pile of hits from chat, email and documents into one readable answer, and why she cannot find a way to call it herself.

That part is the knowledge-synthesis skill, kept in Anthropic's GitHub repository anthropics/knowledge-work-plugins at `enterprise-search/skills/knowledge-synthesis/SKILL.md`. It combines search results from multiple sources into coherent, deduplicated answers with source attribution. It also scores confidence based on freshness and authority, and it summarizes large result sets.

The file's frontmatter, the block of settings at its top, explains why she cannot invoke it:

```
name: knowledge-synthesis
user-invocable: false
```

The `user-invocable: false` line marks the skill as one that users do not invoke directly.